**Q: We have limited QA time. Which Claude latency tweaks are harmless enough to skip our test suite?**

None of them. Every kind of latency lever on the Claude API goes through an eval, meaning a test on your own workload. That includes the lowest-risk group, request and display settings: prompt caching, streaming and thinking display. These aim only to shorten the wait, or the part of it that anyone sees, without changing what the model can do, but an aim still has to be confirmed.

Caching shows why. Moving static content ahead of varying content changes the prompt, so it needs checking. And on a short prompt the time saved can be too small to measure. Lower risk earns these settings first place in the default testing order, not an exemption.